For evaluation in Anthropic's Knowledge Graph Construction with Claude guide, a reader needs the gold-standard triples, the precision/recall scoring scripts, and the instructions. Within the `capabilities/knowledge_graph` directory of the claude-cookbooks GitHub repository, the triples are stored in `data/`, the scoring scripts are in `evaluation/`, and the instructions are in `evaluation/README.md`. Anyone looking for the tutorial itself should open the main notebook in that directory, which is named `guide.ipynb`.